**Q: Is there some scope I can add to my Enterprise Admin API key so it reaches the rate limit and workspace endpoints?**

No scope unlocks them, because the restriction comes from the organization type. The Admin API endpoints for workspaces, API keys and rate limits are available only to Claude Console (Claude Platform) organizations, and a Claude Enterprise (claude.ai) organization cannot use them.

The two types share one set of endpoints under `https://api.anthropic.com/v1/organizations/`, but they authenticate with different Admin API keys and each gets its own subset. On the Claude Enterprise side, that subset includes members, invites, groups, read-only custom roles, spend limits and usage and cost reports. Managing workspaces, API keys or rate limits through the API requires a Claude Console organization and that organization's Admin API key.